App UI for Meta VR and Horizon OS can be assembled from a Jetpack Compose component library and design system called the MetaVrx UI Set. Buttons, cards, controls, dialogs, dropdowns, inputs and `UiSetTheme` are among the subjects covered by an agent skill that builds interfaces with this library. That skill, part of the Meta VR plugin in the Claude marketplace, is `hz-metavrx-ui-set`.